Marta supports the Windows laptops at a small accounting software firm. A developer has asked her to set up a terminal coding assistant, and she has two different install lines in front of her without knowing which black or blue window she opened.

The Claude Code native install has a separate command for each Windows shell, and the prompt tells her which shell she is in. A prompt showing `PS C:\` is PowerShell, where she runs:

```powershell
irm https://claude.ai/install.ps1 | iex
```

A prompt showing `C:\` with no `PS` in front is CMD, where she runs:

```batch
curl -fsSL https://claude.ai/install.cmd -o install.cmd && install.cmd && del install.cmd
```

Once Marta has read the prompt, she pastes the matching line. The command shows no progress while Claude Code downloads, so she waits for the installer to finish.